An empty struct is enough to enable async tools on a Claude Managed Agents session created from Go. The struct, `anthropic.BetaManagedAgentsSessionAsyncToolsEnabledParams`, is passed by pointer with no fields filled in. It occupies the `OfEnabled` slot of the beta union `anthropic.BetaManagedAgentsSessionAsyncToolsParamsUnion`, and session creation accepts that union in the field named `AsyncTools` of `anthropic.BetaSessionNewParams`.

```go
async := anthropic.BetaManagedAgentsSessionAsyncToolsParamsUnion{
    OfEnabled: &anthropic.BetaManagedAgentsSessionAsyncToolsEnabledParams{},
}
session, err := client.Beta.Sessions.New(ctx, anthropic.BetaSessionNewParams{
    Agent:         anthropic.BetaSessionNewParamsAgentUnion{OfString: anthropic.String(agent.ID)},
    EnvironmentID: environment.ID,
    AsyncTools:    async,
})
```